# Quick-reference card: if this is your setup, this CMEK rule applies

Customer-managed encryption keys (CMEK) encrypt stored data under your key. How they combine with zero data retention (ZDR) depends on the product and on the kind of ZDR.

**If your organization is on Claude Enterprise and uses Claude Code ZDR,** it can use CMEK at the same time. The workspace restriction in the next entry is a Claude Platform rule.

**If a Claude Platform workspace is on legacy zero data retention (Legacy ZDR),** it can't have a key. CMEK and Legacy ZDR can't share a workspace.

**If a Claude Platform workspace uses Enterprise Frontier Safeguards (EFS),** you can attach a key. EFS, currently in beta, is also ZDR, but it differs from Legacy ZDR on this point.

**If your Claude Platform organization is on Legacy ZDR and you are running CMEK setup,** expect three actions in the attach step. You switch the workspace to **Standard data retention** (30 days), you attach your key, and you accept the data retention terms.

**If a Claude Platform workspace already has a key,** data retention can't be turned off for it. Treat the attach step as irreversible for retention.

**If you need that traffic in a workspace that doesn't retain data,** create a new workspace and move the traffic to it.